**Q: I've been an MCP Member for a while and would love to be a Maintainer someday. What will I have to show?**

The Maintainer nomination checklist in SEP-2148, "MCP Contributor Ladder" (created 2026-01-15, status Final, preserved as accepted), lists five requirements for the Model Context Protocol project:

- Being a Member for 6+ months with sustained, high-quality contributions.
- Links to demonstrated leadership in a Working Group, an Interest Group, or significant initiatives.
- Evidence that you represent MCP's interests above those of your employer or organization.
- Deep understanding of MCP's vision, roadmap, and design principles.
- Security and governance onboarding, either completed or scheduled.

Six months only makes you eligible for consideration. You also need a Maintainer or Core Maintainer as sponsor and approval by Core Maintainers.